Deciding whether a new litigation matter presents a conflict remains the judgment of the user or the firm when they work with Anthropic's litigation-legal plugin from the claude-for-legal GitHub repository. What the plugin looks after at intake is confirming that a check took place and that the record shows it. That division of responsibility is stated for the conflicts step of the `/matter-intake` skill.